**Q: I set `ENABLE_TOOL_SEARCH` to `true` for Claude Desktop on Microsoft Foundry and nothing changed. What am I missing?**

That environment variable doesn't turn it on there. On Claude Desktop on 3P (third-party) deployments where MCP tool search is off by default, such as Microsoft Foundry, set `toolSearchEnabled` to `true` to get on-demand loading of MCP tool schemas.

Be aware that the key does more on these deployments. It lifts the experimental-beta suppression for the sessions, so requests also carry Claude Code's other experimental beta headers and fields for that provider. Set it to `true` only if your proxy or provider forwards and accepts what it will receive. When it doesn't, requests can fail with HTTP 400.